**`IZoomVideoSDKShareSource` and `IZoomVideoSDKShareSender` (Zoom Video SDK for Linux)**

`IZoomVideoSDKShareSource` is the Zoom Video SDK Linux interface for injecting shared content. It has two callbacks, `onShareSendStarted`, which passes an `IZoomVideoSDKShareSender*`, and `onShareSendStopped`. The sender's `sendShareFrame` has two overloads in the Zoom plugin's API reference (anthropics/knowledge-work-plugins). The single-buffer form takes width, height and frameLength with no rotation parameter, while the Y, U, V form adds rotation.

```cpp
class IZoomVideoSDKShareSource {
public:
    virtual void onShareSendStarted(IZoomVideoSDKShareSender* pSender) = 0;
    virtual void onShareSendStopped() = 0;
};

class IZoomVideoSDKShareSender {
public:
    virtual ZoomVideoSDKErrors sendShareFrame(char* frameBuffer,
                                             int width, int height,
                                             int frameLength) = 0;
    virtual ZoomVideoSDKErrors sendShareFrame(char* yBuffer, char* uBuffer, char* vBuffer,
                                             int width, int height,
                                             int frameLength,
                                             int rotation) = 0;
};
```